**A negative line that lowers a Claude API bill**

A customer reading a Claude API invoice may see a negative figure and take it for a discount or worry that it is an extra charge. Neither reading is right: the figure is existing credit being spent. Anthropic's billing system automatically puts an account's existing balance toward the invoice, so less is owed, and the invoice labels that line "Applied balance."